**A client of ours just spun off a subsidiary as a separate company, and the subsidiary is signing its own contract. Can it inherit the parent's Enterprise Frontier Safeguards workspace if we edit the customer field?**

That field can't be edited. On Claude Platform, a workspace that is linked to a customer under Enterprise Frontier Safeguards (EFS) keeps that customer permanently, and you can neither change the link nor remove it.

Don't route the subsidiary's traffic through the parent's workspace and user profile either. The subsidiary's safety data would then go to the parent's bucket and key. Treat the subsidiary as a new customer: onboard it, wait for Anthropic to approve its own user profile, connect its bucket, and create a separate linked workspace for it.